A museum's collections assistant has a Python script that sends catalog entries to Claude one by one and waits on each reply. None of it is urgent, and no entry depends on another.

The Claude Batch API suits such independent, single-shot work by deferring it to an async queue. With the Anthropic Python SDK, she calls `client.messages.batches.create(requests=[...])`. Each request has a `custom_id`, such as the entry's ID, which lets her match results to inputs. Each also has a `params` object that holds message parameters such as `model`. Here `SONNET` is a variable holding the Sonnet model ID.

```python
batch = client.messages.batches.create(
    requests=[
        {
            "custom_id": c["id"],
            "params": {
                "model": SONNET,
                "max_tokens": 16_000,
                "messages": [{"role": "user", "content": c["summary"]}],
            },
        }
        for c in entries
    ]
)
```

She polls `client.messages.batches.retrieve(batch.id)` until `processing_status` is `"ended"`, reads `client.messages.batches.results(batch.id)`, and checks that each `result.type` is `"succeeded"`.